**TestDino Plugins: supported integrations**

TestDino Plugins, the official plugins and integrations for TestDino, lists three supported integrations in its README. The first is Playwright. The second is GitHub Actions / CI/CD pipelines. The third is MCP-compatible AI agents, meaning agents able to connect to an MCP server such as TestDino's, with Claude Code, Cursor and Codex named in that group.